Usage and cost patterns stop resembling those of a standard chat tool once Claude handles harder, more complex agentic work throughout an organization. That was the reason Anthropic gave on July 2, 2026 for introducing new controls meant to let admins see how Claude is used and manage what it costs. The controls were spend alerts, model-level entitlements and richer analytics for admins, and the product that gained them was Claude Enterprise.